A legacy report generator still calls a Claude model older than Claude 4.5. Whenever its source data is large, requests are rejected up front, even though the data itself fits. The maintainer has been shrinking `max_tokens` by hand for each job.

On models earlier than Claude 4.5, the Claude API returns a validation error when input tokens plus `max_tokens` exceeds the context window, the space shared by input and output. These models can opt in to the newer behavior by sending this beta header:

```
model-context-window-exceeded-2025-08-26
```

With it, the API accepts the request, and if generation reaches the window limit, it stops with `stop_reason: "model_context_window_exceeded"`. Claude 4.5 models and newer work this way without the header. Input that overflows the window by itself still produces a 400 `invalid_request_error` on every model.